The bill for a building-code checker is higher than its developer computed. Each call to Claude Haiku 5.5 carries 97,000 tokens of regulations served through prompt caching, plus about 6,000 new tokens describing a floor plan. The developer counted only the 6,000 when picking a price tier.

Claude Haiku 5.5 is priced by prompt length, with one tier up to 100,000 tokens and another above. On a model priced this way, cache reads and cache writes both count toward the request's prompt length. This prompt measures 103,000 tokens whether the regulations are being written to the cache or read from it.

In the upper tier, base input costs $0.50 per million tokens instead of $0.10, cache reads $0.05 instead of $0.01, and output $2.50 instead of $0.50. Trimming the total to 100,000 tokens or fewer reaches the lower tier.